**Q: Was Zendesk planning to treat easy and hard requests differently in its custom agents, or does everything go through the same loop?**

Zendesk was building a router to send each task to the right place, according to Anthropic's Zendesk case study. In that design, simple requests, like working out what a customer is asking for, take one call to Sonnet. Zendesk chose Claude Sonnet 4.6 as the model for its custom agents. Harder requests go through a longer process in which the agent plans its steps before acting. After each run, the agent reviews its own work and saves what it learned as a skill that it can use next time.